**Q: What do I get back when I register my product for Claude Platform OAuth, and which parts of the registration end up in front of customers?**

The registration is called an OAuth app, and creating it gives your product a client ID. An Admin of your Claude organization does this in the Claude Console. Customers see three things from it when they land on Claude's approval page at `auth.claude.com`: the app's name, its logo, and what it asks for. In Linked billing, that page is where a customer decides whether to tie their Claude organization to your app, so pick a name and logo they will recognize as yours. Claude Platform OAuth is a beta service, and its behavior can change.